Claude Cowork's PRD (product requirements document) drafts are mostly determined by what the user puts in. Three inputs matter most: a real template, one PRD the user likes, and honest answers when Cowork interviews the user about the problem. These move the draft further than any rewording of the prompt, so they are the place to invest effort first when a better draft is wanted.